**The first thing I saw from the Claude orchestration mode example was some shell commands, with no subagents yet. Has the mode failed to kick in?**

Probably not, since that is how the expected sequence opens. The Python example runs `claude-opus-5-6` at `xhigh` effort, and with the mode on, a substantive task should pass through three stages. The model begins by scouting with a few bash commands. It then dispatches the Workflow tool, which fans subtasks out to parallel subagents, even though your prompt did not ask for that. Finally it synthesizes the subagents' reports into one answer.

Two cautions apply. Trivial or conversational requests stay solo and skip the fan-out, and every bash command runs directly on your machine without a sandbox.